**Do I need to prompt Claude to look at its memory?**

*I've just turned on the memory tool in my Claude API app. Should every user message start with something like "read your notes first," or will it look without being told?*

That instruction isn't needed. On Claude 4 and later models, where the memory tool is available, Claude automatically checks its memory directory before it begins a task once the tool is enabled. While working, it saves what it learns in files under `/memories`. In later conversations it reads those files back so it can continue the earlier work. Enabling the tool takes one entry in the request's `tools` list:

```json
{"type": "memory_20250818", "name": "memory"}
```

Your application still has to run each read and write that Claude requests.